**Answered on Monday, silent on Tuesday**

Dev, a QA tester, posted a question in his team's Slack channel without tagging anyone, and Claude answered it. The next day a similar untagged question got nothing. He also wrote to a group DM with two colleagues and Claude, and heard nothing there. He suspects an outage.

This is expected behavior for Claude Tag. Each channel has a **How Claude participates** setting that controls when Claude replies to the channel's messages. Under its default option, **Respond automatically**, Claude replies to a top-level channel message with no @-mention only sometimes, when it judges that the message warrants a reply. Top-level messages in a group DM that includes Claude likewise get an untagged reply only sometimes.

When Dev needs an answer in the channel, he should include `@Claude` in the message, which guarantees a reply.